An IT lead named Farid gets two questions in one morning. A freelance designer he knows asks whether her individual subscription lets Claude browse sites in its own panel. Then his own company's staff ask where that feature is controlled for their organization.

The feature is Claude Cowork's built-in browser, which Claude opens in the Cowork side panel when a task involves opening a site, reading a page or filling a form. It is available in the Cowork desktop app on the Pro, Max, Ultra and Team plans, so the designer has it on any of those plans when she uses the desktop app. Farid's company is on Enterprise, where admins manage the built-in browser in Organization settings → Cowork.